A developer who needs to know which dependencies a Windows Zoom Meeting SDK app requires, how to set up Visual Studio for it, or how to troubleshoot it has one document aimed at all three topics. That document is the "Meeting SDK - Windows Reference". It ships as `windows-reference.md` inside the Meeting SDK skill of the Zoom plugin, a partner-built Claude plugin kept under `partner-built/zoom-plugin` in the anthropics/knowledge-work-plugins repository on GitHub.